FFmpeg converts WAV and MP3 files into the raw PCM (uncompressed audio) that a Zoom Video SDK virtual microphone on Windows sends. The Zoom plugin's "Send Raw Audio" example gives one command for each format, and only the input filename differs between them. Both write `output.pcm` as 16-bit little-endian mono at 32000 Hz.

```cmd
ffmpeg -i input.wav -f s16le -ar 32000 -ac 1 output.pcm
```

```cmd
ffmpeg -i input.mp3 -f s16le -ar 32000 -ac 1 output.pcm
```